**Questions a budget owner asks about the "$1.13 to $0.44" result**

*What was changed?* Anthropic made two additions to the `user` messages of a single Claude Opus 5.5 agent on the Claude API, at `medium` effort, the model's default. One is a running clock such as `[elapsed 252s]`. The other is a sentence at the end of the task: "Time matters here: do not spend time that can be avoided, and the earlier a correct result is obtained, the better."

*On what work?* DRACO, a deep-research benchmark of 100 tasks in 10 domains, scored from 0 to 100 against expert-written rubrics. The runs date from September 24, 2026.

*What was saved, and what was lost?* Average cost per task dropped from $1.13 USD to $0.44 USD. The typical task, meaning the median of per-task ratios, took 47% less time and cost 60% less. The score fell by 4.1 points, with a 95% interval of 2.9 to 5.2 points lower.

*Do the dollars include search and sandbox fees?* No. They cover model tokens at Claude Opus 5.5 list prices. Caching was billed as for a customer using the 5-minute lifetime with a breakpoint at the end of each request: every request reads its predecessor's prompt from the cache and writes the remainder. The first request of an attempt, and any request starting more than 5 minutes after the previous one, writes the full prompt.

*Why are no minutes quoted?* The harness's search, fetch and sandbox tools determined part of the time, and your tools will run at another speed, so time is given as a ratio.

*Is 47% generous?* Probably a little. An Anthropic-internal safety check, which customer requests don't pass through, added time to each request, and the unchanged agent made about twice as many requests on DRACO.